**Design note: a wrapper for the RBAC group default Claude Code managed settings**

We are building an internal tool around `POST /v1/organizations/claude_code/managed_settings/rbac_group_default`, an endpoint of the Claude Code Managed Settings API (beta, Claude Enterprise organizations only). This note records how the tool handles input, success and errors.

**Input check.** Before sending, the tool serializes the `settings` object as compact JSON with non-ASCII characters written as Unicode escapes and rejects anything over 1 MiB, which is how the endpoint measures its maximum document size.

**Clear command.** A separate command sends the body `{"settings": null}`, which removes the default settings.

**Success handling.** The endpoint returns a `BetaClaudeCodeRBACGroupDefaultManagedSettings` object. The documented 200 response looks like this:

```json
{
  "settings": {
    "foo": "bar"
  },
  "type": "claude_code_rbac_group_default_managed_settings",
  "updated_at": "2019-12-27T18:11:19.117Z"
}
```

The tool displays `settings` and `updated_at` to the operator.

**Error handling.** The tool reads `error.details.error_code` and shows the value unchanged. For HTTP 400 it recognizes `settings_document_limit_exceeded`, `settings_history_limit_exceeded`, `request_body_timeout`, `cmek_key_disabled` and `cmek_feature_unsupported`. For HTTP 403 it recognizes `sandbox_egress_restricted`. Any other failure is reported with its status, because the general Claude API HTTP errors can also occur.